# Worked Example: Sending a Follow-Up Through the Zoom Mail REST API

This example follows the code in the Zoom Mail reference of the partner-built Zoom plugin for Claude, in Anthropic's knowledge-work-plugins repository. The goal is to send a meeting follow-up from a server.

**Getting a token.** The reference uses Server-to-Server OAuth. The app posts its base64-encoded `clientId:clientSecret` in a Basic header and receives an `access_token` that is valid for 1 hour.

```javascript
async function getAccessToken() {
  const response = await fetch('https://zoom.us/oauth/token', {
    method: 'POST',
    headers: {
      'Authorization': 'Basic ' + btoa(`${clientId}:${clientSecret}`),
      'Content-Type': 'application/x-www-form-urlencoded'
    },
    body: 'grant_type=client_credentials'
  });
  const data = await response.json();
  return data.access_token;
}
```

**Encoding the message.** The API requires emails in RFC 2822 format, base64 encoded. The helper puts the From, To and Subject lines first, leaves a blank line, adds the body and passes the whole string to `btoa()`.

```javascript
function generateEmailMessage(from, to, subject, body) {
  const message = `From: ${from}\nTo: ${to}\nSubject: ${subject}\n\n${body}`;
  return btoa(message);
}
```

**Sending.** The API's base URL is `https://api.zoom.us/v2/emails`, and the send endpoint is POST `/emails/mailboxes/{email}/messages/send`. The encoded message travels in a JSON field named `raw`, with the token as a Bearer header.

```javascript
const response = await fetch(
  `https://api.zoom.us/v2/emails/mailboxes/${mailbox}/messages/send`,
  {
    method: 'POST',
    headers: {
      'Authorization': `Bearer ${accessToken}`,
      'Content-Type': 'application/json'
    },
    body: JSON.stringify({ raw: encodedMessage })
  }
);
```

**Saving a draft instead.** If the follow-up should be stored as a draft, the JSON body stays the same and only the address changes, to `https://api.zoom.us/v2/emails/mailboxes/${mailbox}/drafts`.